The `code-migration` skill of the Claude Code Migration Kit lists this among its constant behaviors: "A failure seen three times is a rule bug". At that point Claude is told to do three things: stop fixing instances, queue the amendment to the rulebook, and propose regenerating the slice. The skill's standing rules also keep the rulebook, `migration/RULEBOOK.md`, read-only inside loops.